**I've got the Vertex AI settings filled in on my test machine. How do I get them onto everyone else's laptops without retyping it all?**

Export the configuration and push it with your MDM (device management) tooling. In the in-app configuration window of Claude Desktop on 3P, which opens from **Developer > Configure Third-Party Inference…**, click **Export**. For macOS the result is a `.mobileconfig` file, and for Windows it is a `.reg` file. Deploy that file with MDM. When you're setting up Google Cloud's Agent Platform (formerly Vertex AI), export last, after you have set **Inference provider** to **Vertex AI**, completed the **Vertex AI credentials** card and added at least one **Model list** entry.